**Q: If we schedule a self-review with claude-tag-oncall, I take it a human still applies whatever changes Claude proposes?**

Yes, that is how the claude-tag-oncall README frames it. It recommends a periodic self-review routine so that corrections feed back through a person into the oncall memory, the shared notes about each team's oncall that every channel reuses. The README's example prompt has Claude suggest the changes and leaves applying them to a person:

```
Every two weeks, review how alert handling went in this channel and suggest changes to the oncall
memory for a person to apply.
```

The self-review is the fifth step of the suggested rollout, together with any other sweeps the team wants.